Two pull requests disagree in the repository of a genealogy-letter transcriber. Both cover requests the company pays for on behalf of an archive. One adds a beta flag to every call, and the other removes it everywhere.

For Linked billing, a Claude Platform OAuth feature in beta, the answer depends on the request body. The header in question is `user-profiles-billing-2026-10-01`. An operator, the company behind the app, can pay for a Claude API request in two ways:

- **No `billing_policy` field:** the beta header is optional.
- **`billing_policy` with `bill_to` set to `"self"`:** the beta header is required.

Removing the flag everywhere breaks the second form, and also customer-paid requests, since any request that sends `billing_policy` needs it. Both forms keep the archive's user profile ID in `anthropic-user-profile-id`, and both are refused with `linked_billing_required` if Anthropic has limited the organization to billing customers.